**"Our CA is changing": which procedure applies to the MCP tunnel stack?**

Two unrelated certificate authorities can be involved in a Claude Enterprise MCP tunnel stack that Argo CD deploys, and replacing each one takes its own procedure. Find out which CA is meant before acting.

*Is it the forward proxy's CA?* This case concerns you if you built tunnel stack images with a forward proxy's CA added. The work is image builds, done twice:

- Before the switch, place the old certificate and the new one together in `forward-proxy-ca.crt`, build, pin the digests, and apply the change. This window is the only time the file holds two CAs.
- After the switch, reduce the file to the new certificate, then build, pin, and apply once more.

*Is it your own CA for the tunnel's certificates?* Here the work involves the setup component, the part of the stack that stores the certificates in a Secret. With your own CA on Argo CD, `setup.skip` is set to `true` after the first sync and normally stays there. The component has no way to check your CA or domain against the tunnel, so a run that follows a change to the CA's Secret or to `tunnel.domain` can leave running pods with a certificate that the tunnel doesn't trust.

A new CA is one of the cases where setup does have to run. At the sync in the procedure for replacing your own CA, run one full sync with `setup.skip: false`, then return the value to `true`.

The same single run is needed for a new cluster, for the loss of the Secret that the component created, and for a new tunnel ID or domain, at the sync that corrects a wrong one.